A small maker of phone cases suspects one model is defective, though nobody has posted about it publicly yet. He takes payments through Stripe and wants early warning. The review-reputation skill in Anthropic's Small Business plugin makes two Stripe calls for the date window under review. Through `stripe_api_read` it requests disputes created in the window, including each one's `reason` and `status`, and it requests refunds for the same window:

```
GET /v1/disputes
GET /v1/refunds
```

Refunds are included because, in the skill's words, a run of refunds against one product is a theme before it is a review. If buyers keep getting their money back on the same case, that pattern can show up in the analysis before the first bad rating appears.